# Upgrade note: session retention in Claude Desktop on 3P 6.28899.2

This note concerns administrators of Claude Desktop on third-party (3P) who set `chatSessionRetentionDays` or `taskSessionRetentionDays`, the keys that delete chats and tasks after a number of days without activity.

**What changes.** Claude Desktop 6.28899.2 and later delete idle chats and tasks that earlier versions keep past the period. Many can go at once, shortly after the app first starts on 6.28899.2 or later. Users see no notice, and the sessions can't be recovered.

**Why a backlog exists.** Earlier versions keep an idle chat or task for one more period after actions such as these, which 6.28899.2 and later don't count as activity:

* Turning a connector or tool on or off. From Claude Desktop 3.1623.0 until 6.28899.2, this can keep all of that user's idle chats and tasks.
* Renaming or pinning a chat or task without sending a message. This affects only that chat or task.

**What sets the clock.** Idle time starts at the later of two moments: the session's last activity, such as a message, and the app's import of the session. A pin gives no exemption. Opening a chat or a task is activity in Claude Desktop 20.10192.0 or later. In versions before that, opening one counts only until the app quits.

**What to do.** If the overdue sessions should be deleted, no action is needed. If some users' sessions must stay, make the configuration change that keeps them before those users' devices update. Don't rely on `sessionRetentionHold` for this, because Claude Desktop stopped reading that key on December 17, 2026.